**MCP completion message flow**

The completion message flow in the Model Context Protocol (MCP) is a repeated exchange between client and server. First the user types an argument, the client sends `completion/complete`, and the server responds with completion suggestions. Then the user continues typing, the client sends another `completion/complete` request, and the server responds with refined suggestions. Each round uses the same method and is started by the client.